**What happens when the last workspace detaches from External Storage**

A workspace update or a workspace archive can detach External Storage, the bucket an organization registered as its own storage. If no workspace is left using it afterwards, the storage starts draining. The bucket stops receiving new data from the moment the detach takes effect, while existing data remains there until its expiry. The Claude Compliance API logs the start of this state in `GET /v1/compliance/activities` as `org_external_storage_draining`.